Every month a bike-share analytics tool pulls trip archives from city open-data sites. Its Python driver lets the browser save files wherever it defaults to, and on a failed transfer it reports `str(exc)`.

Both habits need changing under the browser toolset, the beta class in the Claude Platform Python and TypeScript SDKs that connects Claude's browser use tool to a driver, the code that operates the browser.

First, the developer creates the download directory personally. It gets mode `0700` and is mounted with `noexec,nosuid,nodev`.

Second, failures get a constant message. The driver reports a failed download as a `download_failed` state change, and its `error` field should hold a fixed phrase, for instance "download did not complete". The exception's own text is the wrong value, because it can contain the file's path or the URL.